Claude Mythos 5 and Claude Mythos Preview are the only two models that drop out when summary-plus-recent-turns requests move from the Claude API to InvokeModel on AWS. The other 16, Claude Mythos 5.2 and Claude Opus 5.6 among them, remain listed. Such calls enable the feature by including the beta `compact-2026-09-04` in the body of the request. The platform in question is Amazon Bedrock (bedrock-runtime), and the feature is keep-tail compaction, which has beta status there.